Motions and similar filings are documents that professionals would otherwise "spend days or weeks perfecting," in the words of Thomson Reuters CTO Joel Hron. For earlier models, he said, drafting them "always required far too much context and precision." As of July 8, 2026, Thomson Reuters was developing advanced drafting capabilities for this kind of complex legal work, and Anthropic's article from that day names the model that put the task within reach: Claude Fable 5.